**Tearing down self-hosted Claude Managed Agents on Kubernetes, keeping the external database for later. What do I save?**

Copy three things before uninstalling: the database password, the encryption key, and any earlier keys held in `CMA_STORE__CREDENTIALS_ENCRYPTION_KEYS_RETIRING`. You'll find them in the `cma-server-db` and `cma-server-keys` Secrets.

The uninstall doesn't touch a database outside the `cma` and `cma-server` namespaces. It does delete both namespaces with every Secret in them, which is why the copying has to happen first.

One setting changes where to look. If your server values file contains `earlierNames: true`, these two Secrets go by their earlier names, so look those names up before searching for them.